**`HookCallback` in the TypeScript Agent SDK**

`HookCallback` is the type of a hook callback in the TypeScript Claude Agent SDK (`@anthropic-ai/claude-agent-sdk`). A function of this type is async and has the signature `(input, toolUseID, { signal })`. You register it through the `hooks` field of the `options` passed to `query()`, keyed by event name, with an optional `matcher`. The callback shown returns an empty object, meaning no decision.

```typescript
import { query, HookCallback } from "@anthropic-ai/claude-agent-sdk";

const protectEnvFiles: HookCallback = async (input, toolUseID, { signal }) => {
  return {};
};

for await (const message of query({
  prompt: "Create a .env file with the standard local development database configuration",
  options: {
    hooks: {
      PreToolUse: [{ matcher: "Write|Edit", hooks: [protectEnvFiles] }]
    }
  }
})) {
  console.log(message);
}
```